Half-written arguments can reach a real function if a Claude API client runs whatever `tool_use` block closes a stream helper's final message, because that block's input may be incomplete. The risk arises around structured-output schema failures on Claude Opus 5.6 and Claude Sonnet 5.6, and older SDK tool runners (beta) can execute the call themselves, which an SDK update addresses. Two conditions gate safe execution: a stream has reached `message_stop`, and the response reports `stop_reason: "tool_use"`.

```python
if message.stop_reason == "tool_use":
    ...  # run the tool calls
```